A QA analyst reviewing a Zoom Probe SDK deployment finds two settings left blank: one for a domain and one for a connection timeout. She assumed they were credentials to be copied from a Zoom account page, but cannot find them there, and needs to know what determines them.

The Zoom plugin in the anthropics/knowledge-work-plugins repository covers these in its environment variables hub, which maps common `.env` keys to products and origins. The two keys belong to the Probe SDK:

```
PROBE_DOMAIN=
PROBE_CONNECT_TIMEOUT_MS=
```

For `PROBE_DOMAIN` and `PROBE_CONNECT_TIMEOUT_MS`, the hub gives the origin as "Product policy + Probe SDK diagnostics configuration". It does not point to Zoom Marketplace, and it states no default values. The analyst therefore checks her product's policy and the Probe SDK diagnostics configuration, and can consult `references/environment-variables.md` in the plugin's `probe-sdk` skill.